**Decision guide: which kind of answer does `/analyze` call for?**

Anthropic's Data Analyst plugin includes the `/analyze` skill, which instructs Claude to classify every data question by complexity level and then to shape the response to match. Three levels exist, and each has its own presentation rules.

**Is the question a single metric, a simple filter or a factual lookup?** It is a quick answer.

```
/analyze How many new users signed up in December?
```

Claude is told to state the answer directly with relevant context and to include the query it used, either collapsed or in a code block, so that the result is reproducible.

**Does it need multi-dimensional exploration, trend analysis or comparison?** It is a full analysis, such as "What's driving the drop in conversion rate?" The key finding or insight comes first. Data tables and/or visualizations support it, methodology and caveats are noted, and Claude suggests follow-up questions.

**Does it ask for a comprehensive investigation with methodology, caveats and recommendations?** It is a formal report.

```
/analyze Prepare a data quality assessment of our customer table -- completeness, consistency, and any issues we should address.
```

The skill specifies five parts for this level:

1. An executive summary with key takeaways.
2. A methodology section explaining the approach and data sources.
3. Detailed findings with supporting evidence.
4. Caveats, limitations and data quality notes.
5. Recommendations and suggested next steps.

The three formats also close differently. The list for a full analysis ends with suggested follow-up questions, the list for a formal report ends with recommendations and next steps, and the list for a quick answer ends with the query.